**After I register Claude Code in Microsoft Entra ID, is gateway sign-in closed until I add people?**

*I assumed a new application starts with nobody allowed in.*

On Entra ID it is the reverse: anyone in your tenant can sign in until you restrict the application. When you set up company-account sign-in to an LLM gateway, available in Claude Code v2.1.347 or later, deciding who gets access is a step of its own. Assign the application in your identity provider to the users or groups who are meant to use the gateway. On Entra ID, also restrict the application to that set, or the whole tenant remains able to sign in. Microsoft describes the procedure at https://learn.microsoft.com/entra/identity-platform/howto-restrict-your-app-to-a-set-of-users.